List Plugin Marketplaces is a beta organization endpoint of the Claude API. It returns the plugin marketplaces that Plugins live in, with the newest marketplace first. The results cover two kinds of marketplace: the ones the organization itself owns and the personal ones that belong to its members. The request is a GET on the base path of the Plugin Marketplaces group:

```
GET /v1/organizations/plugin_marketplaces
```